The reference panel in Anthropic's binder-gauntlet back-tests page reports each computed descriptor twice: for all 24 public reference proteins and for the 16 that are marketed or clinical. Several ranges are identical in both groups. Length runs from 58 to 363 residues, molecular weight from 6.5 to 38.4 kDa, isoelectric point from 4.04 to 9.24, the fraction of charged residues (D, E, K, R) from 0.13 to 0.34, and total chemical liability motifs from 0 to 9. Net charge at pH 7.4 differs: −12.2 to 5.54 for all 24, and −9.59 to 5.54 for the 16.